`client.beta().organization().claude_tag().slack_workspaces()` in the Anthropic Rust SDK maps three beta methods to Claude Tag Slack workspace endpoints. `retrieve(SlackWorkspaceRetrieveParams)` sends `GET /v1/organizations/claude_tag/slack_workspaces/{id}`, and `update(SlackWorkspaceUpdateParams)` sends `POST` to that same path. Awaiting either one returns `BetaClaudeTagSlackWorkspace`. The third method, `list(SlackWorkspaceListParams)`, sends `GET /v1/organizations/claude_tag/slack_workspaces` with no ID in the path, and its result is `Page<BetaClaudeTagSlackWorkspace>`.

```rust
// params is a SlackWorkspaceRetrieveParams
// awaiting returns BetaClaudeTagSlackWorkspace
client.beta().organization().claude_tag().slack_workspaces().retrieve(params).await
```